**root-cause-capa: "cost" and "internal process detail"**

The root-cause-capa skill of Anthropic's Claude for Manufacturing plugin gives examples for two categories that its redaction pass takes out of a customer-facing 8D problem-solving report. "Cost" covers scrap value, rework hours, internal rates and the financial impact of the escape. "Internal process detail" covers machine capability, cycle times, yields, and supplier pricing and terms. In the skill's sample diff, "480 parts, $18,400 at standard cost" becomes "480 parts", with cost given as the reason.